Claude for Android gives the best results with device apps when a request is specific. State the type of action and include the relevant details: recipients, dates, times, and durations. An alarm request should specify AM or PM and any recurring days. A timer request should mention what the timer is for, which helps with labeling, as in "Start a 20-minute timer for my workout." Always review the content in the destination app before sending or saving it.